In a hurry after an evening directors' meeting, a solo general counsel at a medical device distributor asks for a draft before he has done any setup. He figures a standard layout will do for now.

The board-minutes skill in Anthropic's corporate-legal plugin does not allow that shortcut. If the practice-level file `~/.claude/plugins/config/claude-for-legal/corporate-legal/CLAUDE.md` has no minutes format, the skill tells Claude to run cold-start first, and it adds: "Do not proceed with a generic format." The skill's purpose is to draft minutes in the company's house format, which it reads from that file.

Cold-start is the plugin's first-run interview, launched with:

```
/corporate-legal:cold-start-interview
```

It walks through module selection, then a short targeted interview for each active area, and writes the relevant sections to the practice profile.